**Status `200` is the only acceptable answer to the second refresh request**

`200` is the one status that Anthropic's Python Linked billing sample (Claude Platform OAuth, beta) accepts when it repeats a lost refresh. Any `httpx2.TransportError`, even a connect failure, raises `RefreshOnHoldError`, and so does every other status, including `429`, a `503` refusal, or an `invalid_grant` error. In each case the stored `hold_reason` stays `"lost"`.

```python
try:
    response = httpx2.post(TOKEN_URL, json=request, timeout=REQUEST_TIMEOUT)
except httpx2.TransportError:
    raise hold_error(
        connection_id, "Two refreshes got no answer."
    ) from None
if response.status_code != 200:
    raise hold_error(connection_id, "The second refresh failed.")
```